# Lecture notes: a book-finder tool in the Claude Java SDK

A tool runner is an SDK helper that executes your tools when Claude calls them and manages the request/response cycle. It is a beta feature. In Java, each tool is a `BetaRunnableTool` made of two parts: an input class and a lambda. Suppose a library application already has a `Catalog` object and wants Claude to search it.

```java
@JsonClassDescription("Find the shelf where a book is kept")
static class FindBook {
    @JsonPropertyDescription("The title of the book")
    public String title;
}

// A class the application already has.
static class Catalog {
    String shelfFor(String title) {
        return "Shelf 12";
    }
}

void main() {
    Catalog catalog = new Catalog();

    BetaRunnableTool findBook = BetaRunnableTool.of(
        FindBook.class,
        input -> BetaToolResultBlockParam.Content.ofString(
            catalog.shelfFor(input.title)));
}
```

**The name.** No string such as `"find_book"` appears in this code. The SDK snake-cases the class name, so `FindBook` becomes the tool `find_book`, in the same way that `GetWeather` becomes `get_weather`.

**The descriptions.** The text in `@JsonClassDescription` describes the tool as a whole. Each public field is a parameter, and `@JsonPropertyDescription` explains it.

**The generated parts.** From the class, the SDK produces the JSON schema and the input parsing. It also sets `strict: true` on the tool, so the tool uses strict tool use.

**The lambda.** It runs when Claude calls the tool. By then `input` is a parsed `FindBook` instance, which is why `input.title` works without JSON handling. A lambda can reach objects from the surrounding application, here `catalog`. Its return type is `BetaToolResultBlockParam.Content`, so text goes through `BetaToolResultBlockParam.Content.ofString()`.